"Can we get the privacy of keeping no data and still have something that watches for abuse?" a software architect at an online retailer asked his team while reviewing their plans for Claude. Anthropic's announcement of September 1, 2026 described an offering aimed at that pairing: Enterprise Frontier Safeguards, abbreviated EFS. In Anthropic's words, when it is ready, EFS "will combine the privacy of zero data retention with safeguards for detecting misuse." The architect noted the future tense, because Anthropic said the rollout would start later in fall 2026. As of the announcement, the combination was Anthropic's description of what EFS would do once ready, and eligible customers could request access to it.